**`/tasks` in Claude Code: checking on a pull request watch**

`/tasks`, typed at the Claude Code prompt in a terminal, shows whether a watch is running. A watch is Claude's ongoing work on your pull request, and it starts after `/ship`'s review or when you type `/steward`. The entry appears once the review is done and while Claude is idle. It is a scheduled task whose name starts with:

```text
/steward --tend
```

After a watch has ended, look in the session for a line that begins `Stopped watching`.